`tool.check` is the Claude Code event at which the built-in sec-default mod lets a person's plugin only tighten a permission verdict, except for the plain prompt where no permission policy is set. A deny and every other ask, whoever answers it, hold whole over the user tier, where a person's plugins sit. If such a plugin rewrote the verdict without tightening it (a more permissive decision, or the same decision under another reason or with what it names changed), the dispatch is run again past the user tier. That verdict is the answer, as the engine gave it, unless the chain's answer is stricter.